A full usage window in Claude for Government pauses the user's Claude access. Each user has a 5-hour window and a 7-day window, and it takes only one of them reaching 100% to trigger the pause, which lasts until that window resets. During the pause the user can still sign in and browse the web portal but cannot send new messages. For as long as the limit stays full, a dot marks the **Usage** tab.